**How can I test that Claude can write to Microsoft 365 without actually emailing anyone?**

Use a draft. Write tools are the tools in Claude's Microsoft 365 connector that change content, such as by sending email or editing files. If they're on, tell Claude, "Draft an email to myself, but don't send it," and then open Outlook to look for the draft. Pair it with a read test, asking Claude to find a document you know is in SharePoint. When either request fails on a Team or Enterprise plan, check the Microsoft permissions your tenant has approved: open the connector's details under **Organization settings > Connectors** and select **Test permissions**.